Two administrators at a publishing house disagree about whose name Claude should use when it reads their Google Cloud storage. Lena has made a dedicated account holding the roles; Omar granted roles straight to Claude's own identity.

Claude Tag supports both forms, and one field in the **Connect a Google Cloud identity** dialog decides between them: **Service account to act as (optional)**. For Lena's setup, the admin enters the service account's email, such as `claude@my-project.iam.gserviceaccount.com`, and Claude acts as that service account. Only addresses of the form `<name>@<project>.iam.gserviceaccount.com` are accepted, which rules out the default Compute Engine and App Engine service accounts.

For Omar's setup, the field stays empty. Claude then acts as the federated identity itself, the identity that the workload identity pool accepts from Claude's token, with IAM roles granted to it directly on each resource.